# Fragmented design systems and how Bolt consolidates them

Bolt is a vibe coding tool from StackBlitz, powered by the Claude Agent SDK. Users describe a full application in natural language and Bolt builds it, with integrations for databases, payments and deployment built in.

A tool like this needs access to a company's design system to produce on-brand work. Dominic Elm, Founding Engineer at StackBlitz, described a design system as "a somewhat complex system" that has "guidelines, typography, spacing, layout, all these things."

Anthropic's case study of Bolt says that most companies do not keep this material in one place. Typography sits in a Google Doc, and components are spread over Figma files, Storybook instances and GitHub repositories. Rules for spacing and layout might be in a wiki, or only in an engineer's head. The case study names this gap as a major barrier to enterprise adoption of AI development tools: without the company's design language a prototype looks generic, and an engineer rewrites it entirely before it can ship.

Bolt's design system agent gathers the scattered pieces. Users point it at Storybook sites, GitHub repositories, npm packages, Figma tokens and documentation files. The agent makes a thorough pass over each, resolving conflicts, mapping design tokens and working out component variants. Its output is one consolidated intermediate representation of the whole design system.

Inside Bolt, that result appears as a library in which the company's components, sections and pages can be browsed together. StackBlitz chose on purpose not to make Bolt the source of truth. A team continues to change its design system on its own end, then returns to Bolt and reindexes, and the agent applies an incremental update.